An architect named Hye-jin has a Google Drive so large that she no longer knows what is in most of it. Handing the whole thing to an assistant in one go feels like a gamble, since she has never seen how it would group her drawings and contracts.

For a very large Drive, the advisable approach with Claude in Chrome, the browser extension available to paid Claude subscribers, is to start small. Hye-jin logs into Google Drive and limits the first request to one section: a single folder, just her Downloads, or only files from the past year. A prompt such as "Organize only my Downloads folder for now" is enough. She sees how Claude organizes that slice, and she can expand from there until the whole Drive is covered.